Q3, "Inputs", is a question in the founder interview of the launch-your-agent skill (GitHub repository anthropics/launch-your-agent, file `references/interview.md`). It asks "What does it need to read or know to do this well?" and sorts every input the founder names into a Claude Managed Agents primitive, a step the guide calls "the heart of the config". Content on hand, such as docs, samples and exports, becomes Files attached to the session or deployment, or is pasted into the kickoff. Live public information goes to `web_search` / `web_fetch`, which are already in the toolset. The founder's code becomes a GitHub resource on the session or deployment.